`anthropic-version` and `x-api-key` are the two request headers listed for the Claude API's Get Compliance Group endpoint, `GET /v1/compliance/groups/{group_id}`, which retrieves one group by ID. Both carry string values. They differ in one respect: `x-api-key` is marked optional, while `anthropic-version` has no such marking. A version header for this call looks like this:

```bash
-H 'anthropic-version: 2026-10-21'
```